**Q: So if memory writes are blocked in limited sandboxes, my agent can't save anything to its memory store anymore, right?**

That is a misreading. In Claude Managed Agents (beta), the memory store restrictions for `limited` cloud sandboxes cover Claude API calls only, such as a request that creates or deletes a memory, which fails with 403. Memory stores mounted in the sandbox under `/mnt/memory/` remain usable as files. The agent can read and write files there to the extent that each store's access mode allows, so the access mode decides what the agent may do on a mount.